**Measurement in the Email List Growth - Automations.app plugin**

Email List Growth - Automations.app, a 16-skill plugin in the Claude marketplace, combines the creation of signup material with the measurement of its results. The plugin's listing puts both in a single sentence: "Draft signup copy and welcome emails, A/B test offers, and measure confirmed subscribers." An A/B test compares two versions of something, such as a signup offer, to see which performs better. The quantity that the listing names for measurement is confirmed subscribers.

The skill dedicated to this work is `email-signup-testing-and-attribution`. It has two tasks, measuring email list growth and running signup A/B tests, and its description names five things that it takes into account:

- confirmed opt-ins,
- attribution, meaning the crediting of a signup to where it came from,
- subscriber quality,
- cost,
- downstream outcomes, meaning what happens after the signup.

Because quality, cost and later outcomes appear on that list, the skill's view of a test covers more than a count of new addresses.

Measurement also appears in a skill whose main task is drafting. When `email-signup-landing-pages` prepares a signup page for a newsletter, waitlist, resource, course or campaign, measurement is one of four elements that it includes, together with the copy, the layout and the thank-you page.